**We haven't touched any model settings in Claude Enterprise. Which model do people's new conversations start on, and will it stay the same?**

Every new conversation starts on a default model, on every surface (place where members use Claude) that supports it. Out of the box, Claude Enterprise follows Anthropic's default. That default isn't fixed: it updates as models are released and retired, so the starting model can change over time without any action from you. You control the default and can choose your own. One exception applies if you do: where your organization's chosen model isn't available in a product, that product falls back to Anthropic's recommendation.